A marketing agency tracks Claude spending for one client's campaign by filtering on a single project ID. After the team upgrades the project, the total looks too low, and an unfamiliar row starting with `chan_` appears in the ungrouped-by-client, per-project report.

The new row is the same project under a second ID. Upgrading a classic project, the kind that bundles chats, creates a project with its own `chan_` ID. The classic project keeps its `claude_proj_` ID. Reports from Claude Platform's Usage and Cost Analytics API (reporting by project is in beta, header `analytics-usage-cost-2026-08-24`) can therefore list the project under both.

To cover the whole campaign, the filter needs one entry for each ID:

```
claude_project_ids[]=claude_proj_...
claude_project_ids[]=chan_...
```

When grouping with `group_by[]=claude_project_id`, the agency's code adds the two rows together to get the client's total.